After an attempt fails in Claude Code, the lessons from it can be captured in writing by Claude itself. Claude sums up what it learned and produces a handoff message, which Anthropic's guide "Using Claude Code: session management and 1M context" likens to a note from a future self who tried something unsuccessful, addressed to the earlier iteration of Claude. Users can get this handoff through "summarize from here" or through the `/rewind` slash command.